Risk levels are an alternative to binary classification in Claude content moderation. A binary system labels each message as violating or not, while a risk-level system defines several categories representing different degrees of risk. Having multiple levels lets a developer adjust how aggressive the moderation is. As an example, an application might automatically block user queries deemed high risk and flag for human review those users who accumulate many medium risk queries.